Review season has started, and Hana, an HR business partner, has to keep track of several rounds of evaluations at once. She needs to know which rounds exist, who is being reviewed and who is doing the reviewing. Before relying on Claude for any of this, she checks whether its connection to her HR system covers reviews at all.

It does, if the system is Shapes. The Shapes plugin in the Claude Marketplace connects Claude to live HR data through Shapes MCP, and its tool list includes five performance review tools. Three begin with `get_`: `get_performance_review_cycles`, `get_performance_review_participants` and `get_performance_review_reviewers`. The other two end in `_insights`: `performance_review_cycle_insights` and `performance_review_participation_insights`. Hana's questions about rounds, reviewed staff and reviewers match the cycles, participants and reviewers in those names.